The contents of an Enterprise Frontier Safeguards (EFS) Transcript, a readable copy of prompts and responses, are Claude's responses, tool calls with their results, and user messages. Text that the platform (the business serving the customer with Claude) adds to those messages appears too. On Claude Platform, four items are left out: the platform's system prompt, tool definitions, MCP server definitions, and output schemas. Omission is not full protection, because a customer who holds the bucket and sends requests might still infer text the platform adds.